**List price enforcement of Claude Tag spend limits**

Spend limits for Claude Tag, which is Claude working in Slack on Team and Enterprise plans, are enforced at list price and reset each month. Negotiated discounts apply on the invoice. Usage covered by promotional credit shows as $0.00 on the Usage page, where the limits are set, so admins should read the List price column on the Analytics page to see that usage.